Once EFS, short for Enterprise Frontier Safeguards, has been configured in a new workspace of the organization your staff use for Claude, one task remains: confirming that the result is right. This applies when your company also serves Claude to customers and runs staff usage in a separate internal organization. To confirm the beta feature there, open the EFS setup guide and follow its "Check your setup" steps.